A slide-deck review agent for a training company is meant to skip ahead ten slides, yet it advances one and stops. No error shows up in the logs. The developer wrote the keyboard handler for the earlier `computer_20251124` tool and reused it untouched after adopting `computer_toolset_20260801`, the computer use toolset.

The toolset's `key` member accepts an optional `repeat` count from 1 to 100. A handler that ignores fields it doesn't recognize presses the key once, whatever count Claude sent. The fix is to honor the field in the application's own code, shown here in Python, where `press_requested_key` is the developer's existing function:

```python
def handle_key(params):
    for _ in range(params.get("repeat", 1)):
        press_requested_key(params)
```

Handlers written for `computer_20250124` need the same update when they migrate.